**Why skills belong in the runner image**

Committing skills, agents, and commands under `.claude/` is normally enough for a Claude Code project's cloud threads to load them from each repository. That loading is skipped for a thread that runs in a self-hosted environment. There, the place to put skills, agents, and commands is the runner image. The Projects feature is available as a public beta on Pro, Max, Ultra, Team, and Enterprise plans.